**Deployment names in Claude in Microsoft Foundry**

A request to Claude in Microsoft Foundry is addressed to a deployment, which is a Claude model set up inside a Foundry resource. The `model` parameter carries the name of that deployment, and the C# and Go SDKs spell the parameter `Model`. Unless someone picks another name, a deployment is named after its model ID, such as `claude-opus-5-6`, which makes the two easy to confuse. A deployment given a custom name in the Foundry portal has to be called by that custom name.

Three error messages lead back to this value. `Model not found` and `Deployment not found` can mean the name is wrong. They also appear when the model was never deployed, or when the model or deployment is unavailable in the caller's Azure region. For `Invalid model parameter`, the remedy is to send the deployment name and then look in the Foundry portal to verify that the deployment is there and has the right configuration.

Changing where inference runs also goes through the deployment name. Foundry has two hosting options, Hosted on Azure and Hosted on Anthropic, and some models are offered in only one of them: Claude Opus 5.6 is Hosted on Anthropic only, while Claude Opus 5.5 comes in both. To move across, a team adds a second deployment using the model's other hosting version, puts the new name in `model`, and removes the first deployment after traffic has left it. When both deployments share a Foundry resource, the endpoint URL and authentication carry over untouched. A second deployment built in a new resource needs the application's endpoint and credentials updated to match.